**How to run `/employment-legal:investigation-add`**

This guide covers the `investigation-add` skill in the Employment Counsel plugin (employment-legal), published in Anthropic's anthropics/claude-for-legal repository on GitHub. The skill adds data to the log of an open investigation.

**What you type.** Give the command, identify the matter by its name or slug, and then paste or attach the data. The skill's argument hint reads `[matter name or slug, then paste or attach data]`. To add notes from an interview, paste them after the command:

```
/employment-legal:investigation-add [matter name]
[paste interview notes]
```

To add email, attach the export:

```
/employment-legal:investigation-add [matter name]
[attach email export]
```

**What the skill tells Claude to do.** The instructions have four steps, in this order:

1. Load the plugin configuration at `~/.claude/plugins/config/claude-for-legal/employment-legal/CLAUDE.md`. According to the plugin's README, the configuration is stored at this path and survives plugin updates.
2. Load the `internal-investigation` reference skill and run its Mode 2, which is labeled Add data.
3. Once processing is finished, show the surface ratio and the list of surfaced items.
4. If the data covers an item on the sources checklist, prompt the user to update that checklist.

**What to expect back.** The third step gives you two things to read, the surface ratio and the items that were surfaced as significant. The fourth step is conditional. The prompt about the sources checklist is called for when the material you supplied covers one of the checklist's items, and it comes as a prompt to you to make the update.